Turning protection off and destroying a resource in the same step doesn't work with the beta `anthropics/anthropic` Terraform provider. A protected resource can be neither destroyed nor replaced until an earlier, separate apply has switched its protection off, which makes two applies in total. Developers meet this even if they never enabled anything, since the setting defaults to on wherever a type supports it, and not all types do. The setting responsible is `deletion_protection`.